# Worked example: tidying a drafts folder with Claude Cowork

Priya wants a folder of article drafts organized. Her account shows **Chat** and **Cowork** as separate options, and she uses Claude Desktop because a local folder requires it.

**Folder rules.** She adds a file named `CLAUDE.md` to the folder:

```markdown
Group drafts into subfolders by topic.
Write an index of all drafts in index.md.
```

She could have asked Claude to create this file instead.

**Starting.** Priya opens Claude Desktop, selects **Cowork** in the message box, and chooses the folder through **Project or folder**. She picks the approval mode **Manually approve** (labeled **Manual**), under which Claude asks before using new tools or opening new sites. She types "Organize these drafts and flag duplicates" and sends it. When Claude reads `CLAUDE.md`, the session lists it as **Folder instructions**.

**A deletion request.** Claude asks to permanently delete a duplicate draft. Clicking **Allow** would grant more than that one deletion: the permission would cover the entire folder until the session ends, including files Claude hasn't named. Since deleted files can't be restored, Priya doesn't click **Allow**.

**Removing the task.** Afterward she clicks "⋮" next to the task and chooses "Delete". Selecting it in the Tasks list and clicking the trash icon would also work. The task leaves her history immediately, and Anthropic's backend storage systems delete it within 30 days.